# Briefing for Claude organization Owners: a team has asked for Claude Tag

**Background.** A team adopting Anthropic's On-Call Kit (anthropics/oncall-kit), which places Claude in an incident channel, will ask you for a one-time provisioning of Claude Tag, the @Claude presence in Slack. Until you act, Claude Tag can access nothing. You give it an identity with its own service-account credentials, known as an "access bundle", and you decide whether that bundle covers the workspace or only particular channels.

**Your five steps**, as listed in the kit's TAG-SETUP.md:

1. Pair the Slack workspace with the Claude organization.
2. Create Claude Tag's identity and access bundle.
3. Attach connections.
4. Scope the bundle to the team's on-call channel, adding the workspace if desired.
5. Fund the usage balance and set a spend limit for the pilot.

**Permissions requested.** The kit's template message asks for read-only connections to the team's metrics tool, log tool, GitHub org or repo, and pager tool. The pager connection is for reading incidents only; the template asks for "no paging permission yet".

**Cost.** Channel work by Claude Tag is billed to the organization's usage balance under a spend limit, so it does not draw on the seats of the people who use it in the channel. The requesting team proposes an amount. The template offers a few hundred dollars as a common ceiling for a pilot month and leaves the real figure to be measured by the pilot.